**Infrastructure for Claude Code in CI/CD**

Claude Code in a CI/CD pipeline depends on four pieces of infrastructure:

- A CI platform with the claude-code-action installed, or any runner able to call `claude -p`, which runs Claude Code non-interactively.
- Model access through the API, or through Amazon Bedrock, Microsoft Foundry, or Vertex AI where traffic must stay on the organization's cloud agreement.
- MCP servers for the deployment targets.
- A sandbox profile for agent jobs that carries no standing production credentials.